Anthropic's sales plugin, published in the knowledge-work-plugins GitHub repository, does not require any connector. A connector links the plugin to a tool such as a CRM, email or a calendar, but every skill in the plugin also works with nothing connected. In that case the user uploads an export or pastes notes, and the skill works from that material.